**Q: Am I right that "approved" alone isn't enough for an OpenShell agent to retry the blocked request?**

Yes. Under the OpenShell Policy Advisor guide (v0.1.2), the next step after a `/wait` call (`GET /v1/proposals/{chunk_id}/wait`) returns `approved` depends on `policy_reloaded`.

With `policy_reloaded: true`, the merged policy is loaded and the agent retries the denied action. Another `policy_denied` means re-reading the denial, because the rule may not match. Any other failure is surfaced to the user.

With `policy_reloaded: false`, the local sandbox has not observed the reload within the `/wait` window. The agent re-issues the same `/wait` call once with `timeout=30`. If the value is still false, it surfaces the issue to the user rather than retrying blind, and it does not loop tightly.